**Observe first, then edit**

A team switching models may be tempted to paste in every recommended prompt snippet at once. For Claude Opus 5.6, the advised order is to run the existing prompts, watch the results, and apply a fix only to a behavior that actually shows up, for example replies that exceed a word limit. This assumes the prompts currently run on Claude Opus 5.5. If they date from an earlier model, align them with the prompting guidance for Claude Opus 5.5 before turning to the Opus 5.6 patterns.